Each week Mei opens a half-dozen dashboards for her online candle store: one for orders, one for ads, one for email campaigns. An hour later she has a page of scribbled numbers and no clear next step.

The `growth-pulse` skill, one of the task instruction sets in the Claude Small Business plugin, produces a single page on growth. It covers sales by channel, marketing results, customer reviews and three actions for this week.

By default it reads from Gmail, HubSpot, Intuit Mailchimp, Intuit QuickBooks, PayPal, Shopify, Slack, Square, Stripe and TikTok Ads. Those tools are defaults, and customizing the plugin can point the skill at the ones she uses. On a Pro, Max, Ultra, Team or Enterprise plan, Mei types `/` in the chat bar and selects the skill, or describes what she wants to see.